`@zoom/videosdk` is the npm package for the Zoom Video SDK on the web, used with a bundler such as Vite or Webpack. The `build-zoom-video-sdk-app` skill in the partner-built Zoom plugin (Anthropic's knowledge-work-plugins repository) shows it imported as `ZoomVideo`, after which the code creates a client, initializes it and joins a session:

```javascript
import ZoomVideo from '@zoom/videosdk';

const client = ZoomVideo.createClient();
await client.init('en-US', 'Global', { patchJsMedia: true });
await client.join(topic, signature, userName, password);
```